`change.patch` is a unified diff of the harness files edited for a non-baseline variant, such as `v1`, in an eval built with `/claude-api build-eval` for a Claude-powered app. The diff is cut against the user's real source paths, and it sits in the variant directory. The report builder uses it for the diff view in the Harness Changes panel, so leaving the file out means that panel has no diff view.